One report on campaign performance for all connected ad accounts, whether they are on Amazon Ads, ChatGPT Ads, Google Ads, LinkedIn Ads, Meta Ads, Microsoft Ads or TikTok Ads, is available from Claude through Windsor.ai. The Windsor.ai for Paid Media plugin provides it, and the command that generates it is `/campaign-report`.